**I saved over a skill and broke it. Can I undo that in Claude Desktop on 3P, and how far back does it go?**

You can in Claude Desktop 20.10192.0 or later on third-party (3P). Every save of a skill or an uploaded plugin keeps the version it replaces on your device. Open the **Files** tab of the skill or plugin and use **Roll back**. The app retains up to 20 earlier versions of each skill or plugin, and fewer when they take up more than 1 GB. Before Claude Desktop 20.24353.0 that size limit is 200 MB. Don't delete the broken skill to start over if you want its history: deleting a skill or plugin also deletes its earlier versions.